**What details does each cloud ask for?**

Google Cloud Storage needs only a bucket name, Amazon S3 needs a bucket name and a region, and Azure Blob Storage needs an account and a container. In a self-hosted Claude Managed Agents server values file on Kubernetes, these become `bucket` under `gcs`, `bucket` and `region` under `s3`, and `account` and `container` under `azure`. The enclosing key repeats the value of `backend`, as in `{backend: gcs, gcs: {bucket: <bucket>}}`. That object is the value of `server.config.files.store`, which configures storage for the preview Files API.